A recruiter reports that one request to Claude, to sort a folder of interview notes, ended in an error. The help desk analyst opens the logs and faces dozens of entries from that minute, which he has been matching by eye.

Cowork's OpenTelemetry monitoring (Team and Enterprise plans) has an attribute for this. A single prompt may lead Cowork to make multiple API calls and run several tools. The `prompt.id` attribute is a UUID v4 identifier that links all events produced while that one user prompt is processed.

The analyst finds the recruiter's `user_prompt` event, which is logged when a user submits a prompt, and copies its `prompt.id` value. He then filters the events in his observability tool by that value. The result is all activity triggered by that prompt, separated from the rest of the session.